While drafting next year's budget for a network-monitoring dashboard, a lead developer sees two new Claude models announced together and adds a separate line for the one the company can't yet use, guessing that it is a costlier, larger tier.

No separate estimate is needed. Claude Mythos 5.2 offers the same capabilities as Claude Fable 5.2 and shares its specifications and pricing, including the 1M-token context window and $8 input / $40 output per million tokens. The difference is who can use it. Claude Mythos 5.2 is offered only to organizations verified through Anthropic's verification programs, such as the Cyber Verification Program. To request access, the company applies to the program that covers its use case or contacts its account team. Until it is verified, the dashboard can be built on `claude-fable-5-2`.